**Creator/live event companion on Zoom Video SDK React Native: who joins, which features?**

According to the React Native reference in the Video SDK skill of the Zoom Plugin, a partner-built plugin for Claude, the clients in this scenario are audience clients or host clients, and they join custom sessions. Features are enabled selectively. The reference's wording is "Enable selective features: transcription, recording, share, moderation." An event companion app following that note picks which of those four it turns on, for example recording and moderation, instead of treating the whole list as required.